**From one runbook agent to a postmortem PDF**

A downloadable postmortem PDF is the file output that an on-call SRE agent produces in one of Anthropic's Code with Claude workshops. The agent's first form is a single agent given a runbook Skill and custom tools. It then becomes multiagent, with an incident commander running one investigator thread per page, and it gains memory stores that hold team history and its own notebook. These stages belong to "Ship Your First Managed Agent" in `anthropics/cwc-workshops`.